Kwame, a freelance Node.js developer, has assembled the fields for a live-help access token for a client's site. Two questions remain: how to sign it, and how long it should stay valid.

The customer support co-browsing guide in the Zoom plugin (GitHub repository anthropics/knowledge-work-plugins) signs the Zoom Cobrowse SDK token on the server with the HS256 algorithm. It uses `KJUR.jws.JWS.sign` from the `jsrsasign` library and the secret in `process.env.ZOOM_SDK_SECRET`:

```javascript
const { KJUR } = require('jsrsasign');

const iat = Math.floor(Date.now() / 1000);
const exp = iat + 60 * 60 * 2; // 2 hours

const token = KJUR.jws.JWS.sign('HS256',
  JSON.stringify({ alg: 'HS256', typ: 'JWT' }),
  JSON.stringify(payload),
  process.env.ZOOM_SDK_SECRET
);
```

Here `payload` is the object of token claims, including `iat` and `exp`. The issue time `iat` is in seconds, which is why `Date.now()` is divided by 1000. The guide's example sets expiry 2 hours after issue.